Context7 is a plugin in the Claude marketplace that provides Upstash's Context7 MCP server, which is used to look up current documentation. When the plugin is in use, it retrieves version-specific documentation and code examples straight from source repositories and places them in the context of the LLM, so that the material arrives directly in the prompt.